A spreadsheet named "who-is-where-v14" is how a regional hospital supplier tracks which staff sit in which Claude Enterprise team. Department heads email corrections, and a developer is asked to replace the sheet with something that can be compared with the HR system.

The Compliance API's directory endpoints fit. They expose a Claude Enterprise organization's linked organizations, the users in each, the roles defined on each, and its groups with their members. Groups can be role-based access control (RBAC) groups or groups provisioned through SCIM (System for Cross-domain Identity Management).

Reconciling group membership against an external system of record is one intended use. Building reporting dashboards and seeding eDiscovery user lists are the others. Authenticate with a Compliance Access Key (`sk-ant-api01-...`), since Admin API keys get 403 Forbidden. Users and group members need `read:compliance_user_data`, while organizations, roles, and groups need `read:compliance_org_data`.